Sometimes a counterparty's clause sits so far from the team's position that small markups would be harder to read than new text. Only in that case is full replacement of the clause allowed, and the transmittal has to say so, for example by explaining that §8.2 was replaced rather than marked up because the changes were extensive and by offering to walk through the delta. This exception to small edits is set out in `/vendor-ai-review`, a skill in the ai-governance-legal plugin of the anthropics/claude-for-legal repository.